**When the text to replace appears more than once**

A string that Claude asks to replace may occur several times in a file, and changing more than the intended spot would be an unintended edit. Your implementation should confirm that there is exactly one match. If there are more, return an error `tool_result` to Claude with `"is_error": true` and a message such as "Error: Found 3 matches for replacement text. Please provide more context to make a unique match." This unique matching check applies to the `str_replace` command of the Claude API's text editor tool.